New storage and data-transfer lines have appeared on a property manager's AWS bill, and the developer of its lease-summary tool is puzzled, having heard that the safeguards recently enabled for the tool were free.

Both things can be true. Anthropic doesn't charge for Enterprise Frontier Safeguards (EFS), which is in beta on Claude Platform on AWS. The bucket and key that EFS uses live in the customer's cloud account, and the cloud provider bills for them: storage, reads, writes and key operations, plus any applicable network transfer. The transfer line deserves a closer look, because Anthropic reads and writes the bucket from its own regions, which can affect network transfer costs. When the developer explains the bill to the finance team, these charges should be attributed to the cloud provider and not to an Anthropic fee.